**Decision guide: connecting and driving a MongoDB-backed Claude Managed Agent**

Claude Managed Agents runs the agent loop and sandbox on Anthropic's side. A developer who grounds such an agent in MongoDB Atlas makes two choices: how data reaches the agent, and how the application learns that the agent is waiting for an answer.

**Choice 1: the data path**

Three credential-safe paths are available:

- a host-side custom tool,
- a self-hosted sandbox,
- self-hosted MCP.

All three keep the MongoDB secret on the developer's side of the boundary, so credential safety does not decide between them. The Claude Cookbook fraud-review agent uses the host-side custom tool: the session names a tool and its input, and the application runs the query in its own process. That integration is a few lines of Python `pymongo` behind the tool, and another agent can reuse the shape by changing the collection and the tools.

**Choice 2: the trigger**

When the agent calls a custom tool, including one that escalates a case to a person, the session goes idle with the stop reason `requires_action` until it receives a result.

| Situation | Trigger | How the answer is produced |
|---|---|---|
| Development | Streaming event loop | The loop runs the handler or asks the reviewer, then sends the result |
| Production | Webhook registered for `session.status_idled` | The webhook handler queues the case for a reviewer and later POSTs `user.custom_tool_result` |

The reason to switch is that a streaming loop does not survive a restart. Moving to the webhook leaves the data-tool handlers untouched, because they are identical in both versions and only the trigger changes.